The Media APIs of the Zoom Apps SDK (`@zoom/appssdk`) include four methods for cameras and video. `listCameras()` returns an object with a `cameras` field. `setVirtualBackground(options)` takes `imageData` holding base64 image data, and `removeVirtualBackground()` is called with no arguments. `setVideoMirrorEffect(options)` takes a `mirrorMyVideo` option, set to `true` in the example.

```javascript
const { cameras } = await zoomSdk.listCameras();
await zoomSdk.setVirtualBackground({ imageData: 'base64-data' });
await zoomSdk.removeVirtualBackground();
await zoomSdk.setVideoMirrorEffect({ mirrorMyVideo: true });
```